One laptop at a logistics company now talks to Claude on Amazon Bedrock, and Priya has two hundred more to go, a mix of Macs and Windows PCs. Her first plan was to walk each dispatcher through the settings over a screen share.

Claude Desktop on 3P, the deployment that uses a third-party inference provider, removes that work. On the evaluation device, the in-app configuration window (**Developer > Configure Third-Party Inference…**) already holds the Bedrock provider, the connection fields and the models. Clicking **Export** turns those settings into a file whose format depends on the platform:

- macOS uses a `.mobileconfig` file.
- Windows uses a `.reg` file.

Priya then deploys the exported file with MDM, the company's mobile device management system, so the dispatchers receive the Amazon Bedrock settings as managed configuration.